**Refusal on a message thread, token in hand. Can I just retry on the same thread with a different `model`?**

No. When a request on a message thread enables Resumable Messages (Claude API beta, header `resumption-2026-10-08`) and is refused with resumption type `available_on_other_model`, the retry must carry the full conversation. You can send it in a new create request, or send it without `thread`.

This rule holds whether you want the other model to take over the turn or to start it again. The normal retry requirements also remain: send within 5 minutes, set `resumption.token` to the token, choose a `model` that a fallback credit retry allows, and leave `fallbacks` out.